**I'm new to the Compliance API. When an outsider accepts an invitation to one of our artifacts, how do I see which account accepted and what access it got?**

Read two fields on the `claude_artifact_invite_accepted` activity, which `GET /v1/compliance/activities` returns after someone outside the organization signs in with a verified account and accepts an artifact invitation. The activity is recorded in the artifact owner's organization.

The field `invitee_user_id` answers the "who": it is the tagged user ID of the account outside your organization that accepted. The field `role` answers the "what": it is the access level the invitation grants, for example `reader`. Use `invitee_user_id` to identify the accepting account, since `invitee_email` describes where the invitation was sent and can be a placeholder.